**Q: I'm worried that `SELF_HOSTED_AGENT_PROXY_ACCEPT_INLINE_SECRETS=false` blocks every credential, so our Claude Code self-hosted Agent Proxy wouldn't even get its Anthropic tokens. Is that what happens?**

No. The setting targets values that come from your organization's settings: saved secrets, header values that bundle rules add, OAuth sign-in tokens, and tokens made from a saved private key or service account key. Anthropic refuses requests through that proxy that need one, and the self-hosted Agent Proxy itself also refuses any such value it's sent.

Two things carry on. The proxy still gets the Anthropic tokens it keeps, which are the runner and session tokens that the Anthropic API accepts directly. Credentials that use a secret reference, a `secret:<id>` pointing to an entry in the proxy's secrets file, still work as well.